**Am I right that Remote's connector for Claude covers contractor invoices as well as employee expenses?**

You are. The Claude marketplace listing for Remote MCP, which connects AI tools to Remote's global employment infrastructure, includes two tools for each. For employee expenses there are `list_employee_expenses` and `get_employee_expense_stats`. For contractor invoices there are `list_contractor_invoices` and `get_contractor_invoice`. That makes four tools in all across expenses and invoices, with one `list_` tool and one `get_` tool on each side. The expense tools have "employee" in their names, while the invoice tools have "contractor."